**A risk list for an agent that shops or books online**

Anyone reviewing an agent that acts on live websites should plan for three weaknesses: page content may attempt prompt injection, steps take time, and what Claude sees in a screenshot may be read inaccurately. None of these is particular to browsers. They are general agent limitations that come from the computer use tool, which controls a desktop, and they pass on to Claude's browser use tool, `browser_toolset_20260801`.